Asked what the plant uses for orders and invoicing, a production supervisor types a single word: "Infor". He has only ever heard colleagues call it that.

The `onboarding` skill of the Claude for Manufacturing plugin does not treat that word as enough, and has Claude ask which one he means. Infor M3 is a different product from Infor CloudSuite Industrial and from Infor LN, and the plugin supports only M3. If he answers M3, the connector is tested on the spot as one of the four supported ones. If he answers CloudSuite Industrial or LN, it is handled as a named system: the name is accepted, the data runs on exports for now, and connector options wait until Step 12. Should he not know, the skill accepts "I'd have to ask" as a complete answer.